A corporate development associate has been asked to trace a rival's deal history. Her boss wants a list of the mergers, details on one particular deal and the names of the firms that advised the company.

S&P - Deterministic Retrieval, a plugin in the Claude marketplace for S&P Global data, lists three merger and transaction tools:

```
get_mergers_from_identifiers
get_merger_info_from_transaction_id
get_advisors_for_company_in_transactions
```

Their names match the three parts of the request: mergers, information on one merger, and advisors for a company in transactions. Only the first ends in `_from_identifiers`, the plugin's most common ending, while the second ends in `_from_transaction_id`. The plugin was built by Kensho, and its listing says that the customer keeps full control over orchestration, tool selection and execution, so the associate's team decides which of the three to run.